**Q: Every metric on my Claude support chatbot plan has a number except AHT. Did I miss one?**

You didn't. Average handle time (AHT), the average time the chatbot takes to resolve an inquiry, comes without a fixed numeric target because it varies widely with the complexity of the issues. A question about opening hours and a multistep insurance quote are very different jobs.

The goal is relative: in general, aim for a lower AHT than your human agents achieve. In that cell of your plan, write "lower than human agents" and use their handle time as the comparison. AHT is one of the business impact metrics, alongside deflection rate, sentiment maintenance and customer satisfaction score.